**`org_sso_seat_tier_assignment_toggled`**

`org_sso_seat_tier_assignment_toggled` is the Claude Compliance API activity type recording that the organization's single sign-on (SSO) seat tier assignment was toggled. The boolean `enabled` tells whether seat tier assignment is enabled after the change. `previous_enabled` tells whether it was enabled before, and it is optional and nullable. An excerpt from `GET /v1/compliance/activities`, with other fields omitted, for turning the setting on:

```json
{
  "type": "org_sso_seat_tier_assignment_toggled",
  "enabled": true,
  "previous_enabled": false
}
```